`claude-haiku-4-5` is the Claude API model ID for Claude Haiku 4.5, which remains served and has a 200K context window and 64K maximum output. The two Haiku versions before it are retired: Claude Haiku 3.5 retired on February 19, 2026 and Claude Haiku 3 on April 20, 2026, with Amazon Bedrock and Claude Models on Google Cloud (Google managed) setting their own schedules. For both, the suggested replacement is `claude-haiku-5-5`.